**Our audit feed says the Office agents export headers were "set", but I swear I just re-saved the same value. Did something change?**

Possibly nothing did. In the Claude Compliance API (`GET /v1/compliance/activities`), the `org_office_agents_otlp_settings_updated` activity has an optional `otlp_headers_change` field describing what happened to the OpenTelemetry export headers. It reads `"set"` for any non-empty submission, and resubmitting an unchanged value counts. The other values are `"cleared"` and `"unspecified"`, and the field is null when the update neither set nor cleared the headers. You can't compare old and new headers from the activity, because header values are never included. A `"set"` therefore tells you headers were submitted, not that they differ from before.